**Granting standing permission for costly actions partway through a session**

Some applications offer a mode switch that, once on, gives ongoing consent for something expensive, like starting multiagent workflows automatically. The consent is announced when the mode begins, restated briefly every several turns, and withdrawn through an exit notice once the mode ends. In the Claude Messages API, on supported models including Claude Opus 5.6, the grant is made through an entry with `"role": "system"` added to `messages`, that is, a mid-conversation system message.